**Questions and answers on CRED's engineering approach with Claude Code**

*How did CRED describe its aim in adopting AI?*

The team at CRED, the Indian fintech platform, said in Anthropic's customer story that it set out to rethink its core workflows. The purpose was "to create a flywheel of faster research and decision-making cycles, driving higher-quality execution."

*Which jobs did Claude Code take on?*

Claude Code, Anthropic's terminal-based tool for delegating coding tasks, had three roles at CRED. It supported the end-to-end development lifecycle in new and existing projects, from identifying incremental solutions to writing, testing and committing code. It divided complex problems into manageable steps, with features like Claude.md keeping context structured. It also produced clear, structured documentation for existing codebases.

*Did it change which projects got done?*

According to the CRED team, it did. Claude Code empowered team members to drive projects end-to-end independently. Initiatives that had sat lower on the priority list, and that might have remained on hold, were taken up and finished faster.

*What was CRED planning for work that spans several repositories?*

Its roadmap included implementing repository-level knowledge indexing, intended to let the system deeply understand and use the context of complex, multi-repository environments. The ultimate vision involved training Claude Code to make coordinated changes across multiple repositories that use different programming languages, so that developers could work end-to-end with greater efficiency. Both items were described as plans.